A design team that wants to judge competitor flows by scores and evidence can have Claude Cowork produce a heuristic-scored teardown. Claude works from the team's own files, such as competitor screenshots and a heuristic rubric, so the scores rest on material the team can check. Claude Academy teaches this workflow in its Design category as a roughly 10-minute use case titled "Competitive teardown and heuristic audit."